**Our HIPAA configuration was applied months ago. I'm just moving someone from a Chat seat to Chat + Claude Code. Anything to do first?**

Have that member back up their local work before you change the seat. With the HIPAA configuration applied to your Claude organization, the backup request comes before giving any member access to Claude Code, and moving someone from a **Chat** seat to a **Chat + Claude Code** seat counts as giving access.

Once they have access, their computer can permanently delete work that has been idle for 30 days, or for the cleanup period that's set. Treat the backup as an ongoing part of administration: it applies each time a member gains Claude Code access, not only during the initial rollout.